**2576px / 3.75MP: an image ceiling for screen-operating agents**

How large can the screen images be when an agent drives a computer? The figures to remember are 2576 pixels and 3.75 megapixels, written 2576px / 3.75MP. They mark the maximum resolution for computer use on Claude Sonnet 5. Below that ceiling the capability works across a range of resolutions, so a developer can choose a smaller size such as 1080p, 720p, or 1366×768.